**Effort sweep on Claude Fable 5.1: where to begin**

`high` is both the default effort level on Claude Fable 5.1 and the recommended first setting to measure. Effort trades off intelligence, latency, and cost. After `high`, run your own evals at the four remaining levels: `low`, `medium`, `xhigh`, and `max`. A sweep completed earlier on Claude Fable 5 does not replace this one, because an effort level name doesn't correspond to the same amount of thinking from one model to another.